**Q: I keep hearing the name Yoodli in sales training circles. What is it, exactly?**

Yoodli is a secure, experiential learning platform from a North American software startup, built on Anthropic's Claude Platform. It uses AI sales roleplays so that enterprise teams can practice high-stakes conversations before those conversations happen. The user talks with an AI persona, a simulated counterpart that listens, pushes back and stays in character. Different teams use it for different situations: sales reps rehearse discovery calls, customer success teams prepare for escalations, and leaders practice difficult feedback conversations. Anthropic's case study on Yoodli names Snowflake and Google Cloud among the organizations that use it to train thousands of employees at a time.